An `evaluated_permission` of `"allow"` removes the confirmation step from a custom tool call in Claude Managed Agents. The client sends no `user.tool_confirmation`; it runs the tool named in the `agent.custom_tool_use` event and replies straight away with a `user.custom_tool_result`. The TypeScript branch below relies on `callTool`, a function the developer provides to execute the tool and return its text.

```typescript
case "allow": {
  await client.beta.sessions.events.send(session.id, {
    events: [
      {
        type: "user.custom_tool_result",
        custom_tool_use_id: event.id,
        content: [{ type: "text", text: await callTool(event.name, event.input) }]
      }
    ]
  });
  break;
}
```